**Does the Messages API remember my conversation between calls?**

*I assumed the server kept the chat going for me, the way the claude.ai app feels.*

With the Messages API, managing the conversation history is your job. The Messages API is direct access to Claude models, and it is best suited to single-turn responses and to cases where you want low-level control. That control comes with three responsibilities. You keep the conversation history, you write the tool loop (the code that handles tool calls and continues the exchange), and you bring your own sandbox. If you would rather have sessions that retain history and files for you, Claude Managed Agents is the alternative on Claude Platform.